The MCP Inspector fails at startup on Arjun's machine, and the error alone doesn't show where it came from. He wants the stack trace for a bug report.

The `mcp-inspector` launcher reads two environment variables, `MCP_DEBUG` and `DEBUG`. Either one appends the error stack to a top-level `--web` or `--tui` failure:

```bash
MCP_DEBUG=1 mcp-inspector --web
```

The TUI client also reads both variables itself, under the same rule, for its own top-level failure. A `--cli` failure is different: it always prints its JSON error envelope instead.

The value has to be meaningful. `0`, `false` and an empty string count as off, so a stray `DEBUG=0` in Arjun's shell profile doesn't turn stack traces on. `DEBUG` also continues to work as the namespace filter of the npm `debug` package.